**Does a Claude Code project use a single model for everything, or can the main chat and the workers be set separately?**

They're separate, and both settings are in **Project settings > General**. **Threads** sets the model and the effort level for new threads, the sessions that carry out each task. **Coordinator** sets the model for Claude in the project conversation, where you send work and Claude routes it.

Note that **Threads** applies to new threads. For one that's already running, use that thread's model picker, and for a single task that needs a different model, ask for it in the task. Projects are in public beta on Pro, Max, Ultra, Team, and Enterprise plans.